Quoting an earlier agent reply inside a new `user.message` calls for a filtering step in Claude Managed Agents (beta). The emitted content may include a placeholder for material withheld by Anthropic model policy, and the API returns a 400 error for any user event that contains one. The placeholder to drop is the block below, which carries nothing else and occurs only in platform-emitted content:

```json
{"type": "redacted"}
```